**Q: I handle HR at a small company and I'm curious how deep the Gusto plugin for Claude goes on staff records. Is it just a roster of names, or is there more?**

There is more than a roster. The Gusto plugin, which connects Claude to your Gusto account, lists these employee and compensation tools: `list_employees`, `get_employee`, `get_employee_earnings_summary`, `list_employee_home_addresses`, `get_employee_home_address`, `get_employee_rehire` and `get_compensation`. Going by their names, they cover the employee list, an individual employee, earnings summaries, home addresses, rehires and compensation. Employees and home addresses each come as a pair, with one `list_` tool and one `get_` tool. All seven names begin with `list_` or `get_`.